Ben, an events planner, keeps tweaking his brand colors and is tired of copying each change from a JSON file into a matching stylesheet. Next quarter, his admin also wants to roll the same brand out to everyone.

In Claude Desktop on third-party (3P) 6.6395.0 or later, a design system folder added in Settings can leave out `tokens.css`, the stylesheet version of the brand's values. Claude Desktop generates it from `tokens.json`, so Ben can maintain just the JSON file. Claude Desktop also replaces any `tokens.css` whose first comment says it was generated from `tokens.json`, which means hand edits to such a file get overwritten.

The shortcut doesn't carry over to the company-wide rollout. A design system for the organization is packaged as a plugin, and plugins must always include `tokens.css`.